**"Continue without mailbox access"**

"Continue without mailbox access" is the setup-screen option in Claude for Outlook that lets you use Claude on the open email while the mailbox connection is not working yet. Triage, search, and free/busy lookups remain off until the connection works. If you skipped the "Connect your mailbox" screen this way, you can connect afterward: find the warning button in the same row as the + button at the message box, and select it to get "Connect" and "Copy link".